**Which side of a swap sets the value**

If one asset is given up and another is received at the same moment, the two recorded values may disagree, and one side has to serve as the reference. Under the equal-value exchange approach to ASC 845, the asset surrendered (the outflow) is treated as the best evidence of the received asset's fair value, so the inflow legs are the ones repriced to match. This is how the tres-asc845-swap-reprice-skill in the TRES Finance plugin for Claude Code handles simultaneous swaps.